**Q: Managed Agents session created, nothing happening. How do I give it the user's prompt?**

Send a `user.message` event to the session. In Claude Managed Agents a user turn is an event, delivered with `client.beta.sessions.events.send` in the Anthropic Python SDK. The call takes the `session_id` and an `events` list; the message's `content` is a list of blocks, here a single `text` block. `session` is the object returned by `client.beta.sessions.create`:

```python
client.beta.sessions.events.send(
    session_id=session.id,
    events=[
        {
            "type": "user.message",
            "content": [
                {
                    "type": "text",
                    "text": "List the three most recently updated repos in the anthropics org.",
                }
            ],
        }
    ],
)
```

If the session was created with `vault_ids`, the agent's MCP calls for this turn use that vault's credential.